# Amazon S3 and Google Cloud Storage compared: External Storage check failures

Customer-owned storage for Enterprise Frontier Safeguards (EFS, in beta) works with Amazon S3 and Google Cloud Storage buckets. In the Admin API, a bucket is registered as External Storage, activated, and attached to a workspace. The errors look alike on both clouds, but recovery differs.

## Activation

On either cloud, a failed check yields a 400 with `error.details.error_code` equal to `storage_verification_failed`.

| | Amazon S3 | Google Cloud Storage |
| --- | --- | --- |
| Failed check | Fix each `failed_checks` object (`check`, `role`, `message`) and activate again. `already_registered` has its own fix. | Follow each `message` in `failed_checks`, wait 10 minutes if you apply the setup again, then resend. |
| 400 with no `error_code` | Anthropic refused the AWS account ID, bucket name, or region. | Anthropic refused the region, project number, or bucket name. |
| 503 with no `error_code` | The check couldn't run, on activate or attach. | The check couldn't run, on activate. |

For the codeless 400, the error's `message` gives the next step. For the codeless 503, try again in a few minutes. On Google Cloud Storage, a `message` may tell you to create new External Storage, in which case you activate the new one.

## Attaching `transcripts_storage`

Both clouds return a 400 when the bucket in `transcripts_storage` is refused. A failed check changes nothing, so `safeguards_storage` in that request stays unattached too.

The clouds diverge when the code is `storage_verification_failed` and the single failed object has `check` set to `transcripts_support`. With S3, resending won't help, and the `message` explains why. With Google Cloud Storage, do what the `message` says and resend.

Contact your Anthropic account team for `already_registered`, or when the error says storage can't be attached for transcripts yet. For remaining checks, fix what the `message` names and resend.